Marisol has just been made tenant administrator for her agency's Claude for Government deployment, which covers three organizations: field inspections, legal and the budget office. She assumes she will have to hook up the agency's login system three separate times, once per office, and blocks out a week for it.

She doesn't need to. In Claude for Government, the Identity and access page is where tenant administrators verify email domains, connect single sign-on and SCIM, and write the routing rules that decide which organization each person is placed in. These settings are configured a single time for the tenant, and every organization in that tenant shares them. Marisol connects the identity provider once on that page, then uses routing rules to place inspectors, lawyers and budget analysts in their own organizations.